**Q: My global npm config points at a non-default registry, so I'll have to change it before installing liteparse for Contract Reasoning, right? And where does the server look for liteparse?**

No change is needed. The documents server behind the Contract Reasoning skill in Claude for Healthcare has its own `.npmrc`, which pins the public npm registry. The install behaves the same whether or not your global npm config points somewhere else.

The server can find liteparse, its extractor for scans and Office files, in three places: at the path given by `$LITEPARSE_PATH`, in the server's own `node_modules`, or as `lit` on your PATH. It reports which one it is using in `extractor`.